Three birthdays falling in the same month, and a budget that should flex to cover them, is the kind of small detail people track in their heads, do poorly, and feel stress over. That is the view of Chase Adams, Rocket Money's VP of AI Engineering, who told Anthropic that carving out these small mental burdens is the best use of AI. Asked where he wants to take the product, Adams said they can be handed to Rowan, the Claude-based financial assistant that Rocket Money users reach by text message.